Planning how much handler code a Go application needs starts with asking where each tool executes. For searching the web and executing code, the Claude API's server does the work. For the other two common Anthropic-defined tools, the work falls to your program, which receives a `tool_use` block and carries it out on its own side. Those client-executed tools are bash (`ToolBash20250124Param` in the Anthropic Go SDK) and the text editor (`ToolTextEditor20250728Param`).